A connector that Anthropic turns down for the **Continue with Claude** dialog box (beta) can be submitted for another review. The reason for the decision is available by contacting Anthropic support. You'll recognize this situation in the Claude Console, under **Connectors** on the OAuth app's **Settings** tab, when the connector's **Sign-up with Claude** column shows **Not approved**.